**Test plan: edge cases for a keep-tail compaction helper**

These cases cover a Python SDK chat loop for the Claude API that uses keep-tail compaction, the beta technique of summarizing older turns while retaining recent ones verbatim. The logic under test, with `turn` starting at 1 and `KEEP_TURNS = 2`:

```python
if conversation_tokens > COMPACT_AT_TOKENS and KEEP_TURNS < turn < len(QUESTIONS):
    split = -2 * KEEP_TURNS
    older, recent = history[:split], history[split:]
```

**Case 1: over the threshold on turn 2.** Expect no compaction. The condition demands more turns than are kept, since otherwise `older` would be empty.

**Case 2: over the threshold on turn 3.** The history has six messages, as each turn is a `user` message plus one assistant reply. Expect `split` to be -4, `older` to hold two messages and be passed as `messages`, and `recent` to hold four, beginning with a `user` message.

**Case 3: over the threshold on the final question.** Expect no compaction, because `turn < len(QUESTIONS)` is false.

**Case 4: a conversation with tools.** Assert that each tool call lands on the same side of the cut as its result. The API rejects a compaction request that ends in an `assistant` turn whose tool call lacks a result, so the helper must shift such a cut.

**Case 5: model configuration.** Assert that the model ID is a supported one. The Opus IDs are `claude-opus-5-6`, `claude-opus-5-5`, `claude-opus-5`, `claude-opus-4-8`, `claude-opus-4-7` and `claude-opus-4-6`. Sonnet has `claude-sonnet-5-6`, `claude-sonnet-5-5`, `claude-sonnet-5` and `claude-sonnet-4-6`, and Haiku has `claude-haiku-5-5`. The Fable IDs are `claude-fable-5-2`, `claude-fable-5-1` and `claude-fable-5`. Mythos adds `claude-mythos-5-2`, `claude-mythos-5-1`, `claude-mythos-5` and `claude-mythos-preview`.